**The dispatcher is still at zero replicas after I upgraded the server chart. How do I get sandboxes back?** *Self-hosted Claude Managed Agents, Kubernetes, three environments.*

Upgrade the sandbox chart. That step restarts the dispatcher, the component that manages sandboxes. Do it only once the server chart upgrade has succeeded:

```bash
helm upgrade cma kubernetes/chart --namespace cma -f cma-values.yaml --wait
```

You'll run it three times, once per environment, each with that environment's Helm release name, namespace and sandbox values file in place of `cma`, `cma` and `cma-values.yaml`.

One kind of cluster is handled differently. On GKE 1.36.3-gke.1767000 or later with sandboxes on the `v1alpha1` API, follow the steps for your GKE version in place of this command.